**I'm just getting started with Claude Managed Agents on my laptop, in Ruby. Do I have to paste my API key into the script for the client to work?**

No, and for local development it is better not to hardcode a key. Construct the Anthropic Ruby SDK client with no arguments:

```ruby
require "anthropic"

client = Anthropic::Client.new
```

Called this way, the client resolves its credentials from the environment. It can use the `ANTHROPIC_API_KEY` environment variable, the `ANTHROPIC_AUTH_TOKEN` environment variable, or a profile created by signing in with the `ant auth login` CLI command. Set up any one of the three and the bare constructor finds it. If you choose the CLI profile, be aware that the Ruby client, through at least gem version 2.22.0, never renews that sign-in.